**`Plugin directory not found at path: <path>`**

This message appears on the **Errors** tab of Claude Code's `/plugin` panel. It applies to an enabled plugin whose marketplace (the catalog it comes from) lists it by a relative path, such as `./plugins/my-plugin`, when no directory exists at that path inside the marketplace. If you maintain the marketplace, correct the entry's `source` path or restore the folder. If you don't, report the message to the marketplace owner.